**`upstream_model:` in a `models:` entry**

`upstream_model:` is a map inside a `models:` entry of the Claude apps gateway's `gateway.yaml`. Its keys are the `name:` values of upstreams (the inference destinations), and each value is the model ID that upstream receives.

```yaml
models:
  - id: claude-opus-4-8
    label: Claude Opus 4.8
    upstream_model:
      bedrock-pt: arn:aws:bedrock:us-east-1:111111111111:provisioned-model/abcdef
      bedrock-od: us.anthropic.claude-opus-4-8
      anthropic-fallback: claude-opus-4-8
```

Here Claude Opus 4.8 goes to `bedrock-pt` as a provisioned-throughput ARN, to `bedrock-od` as an on-demand Bedrock ID, and to `anthropic-fallback` as `claude-opus-4-8`.